**Two places that explain why a language server didn't start**

If you installed a code intelligence plugin in Claude Code and its language server isn't running, you can read the reason in two places. Inside a session, type `/plugin` and open the **Errors** tab, which shows a reason such as:

```text
Executable not found in $PATH: "<binary>"
```

The debug log is the second place. Running `claude --debug` records the failure there in this form:

```text
LSP server <name> failed to start: <reason>
```